**Our dashboard labels `claude_code.session.count` as "active users". It looks high. Is it wrong?**

The label is wrong. Claude Code emits the `claude_code.session.count` OpenTelemetry metric when a session starts, so it counts sessions and not people. It rises without adding an active user when one person starts many sessions, and also when a session never receives a prompt.

To count active users, count distinct `user.account_uuid` values on `claude_code.user_prompt` events, or on the `claude_code.token.usage` metric if you export only metrics. That attribute has its own limits: it doesn't identify people in Claude Tag channel sessions, and it is missing from sessions that have no Claude account.